Begin at "no", switch to "yes" on approval, then send the outcome: these three steps answer a paused tool call in a Claude Managed Agents session from Go. An unattended run should stay at "no", which means your own `approve` function returns false there. The outcome travels with the paused event's ID in `anthropic.BetaManagedAgentsUserToolConfirmationEventParams`, a type in the beta namespace of the Anthropic Go SDK.

```go
current := stream.Current()
result := anthropic.BetaManagedAgentsUserToolConfirmationEventParamsResultDeny
if approve(current) {
    result = anthropic.BetaManagedAgentsUserToolConfirmationEventParamsResultAllow
}
_, err := client.Beta.Sessions.Events.Send(ctx, session.ID, anthropic.BetaSessionEventSendParams{
    Events: []anthropic.BetaManagedAgentsEventParamsUnion{{
        OfUserToolConfirmation: &anthropic.BetaManagedAgentsUserToolConfirmationEventParams{
            ToolUseID: current.ID,
            Result:    result,
        },
    }},
})
```